A sales manager named Tomás wants a pipeline dashboard that the twelve people in his Slack channel can open from a link. His current method is a spreadsheet that he exports, uploads, and replaces every time a number moves.

Claude Tag, Claude working inside Slack channels, can deliver this as a hosted page: a web page published on claude.ai and linked in the Slack thread. Hosted pages are the form it uses for dashboards, prototypes, and reports. Tomás tags `@Claude` and asks for the dashboard, and the link appears in the thread.

The page stays available after the working session ends, so the link still opens later. When he wants a change, he asks in that thread and Claude updates the page. Anyone with access to the channel can open it, which means his teammates there can view it too.